**107 operations, 69 path templates, 16 tags: the Zoom Team Chat API inventory**

Sixteen operations each make two channel groups the largest in this inventory of the Zoom Team Chat API: one is tagged Chat Channels and the other Chat Channels (Account-level). The next largest tags, or endpoint groups, are Chat Messages at 15 and Shared Spaces at 13. In total the inventory counts 16 tags, 69 path templates and 107 endpoint operations. These figures come from `references/team-chat.md`, the Team Chat reference in the Zoom plugin for Claude in the anthropics/knowledge-work-plugins repository.